Before announcing to 300 employees that their Microsoft accounts now open Claude, Yuki, an IT manager at a retail company, wants evidence that the connection works.

Two checks verify a Microsoft Entra ID single sign-on (SSO) setup for Claude. The first applies only when SCIM provisioning is enabled, which is possible on Enterprise plans and eligible Console organizations: trigger a provisioning cycle and confirm that people appear in Claude's admin settings. The second is to have a test user complete an SSO login and check that they land in the organization's workspace.

Yuki's company is on an Enterprise plan with SCIM turned on, so she runs both. She picks a tester who is assigned under **Users and groups** in the Claude application in Entra, because only assigned people can sign in. A Team plan, which skips SCIM, performs the login test alone.